Giving Claude screenshot, mouse and keyboard control of a desktop takes just one required parameter in a `tools` entry on the Claude API: `type`, set to `computer_toolset_20260801`. Three optional parameters complete the list of four. Settings for individual member tools (actions such as `zoom`) go in `configs`, and a prompt caching breakpoint goes in `cache_control`. The last is `allowed_callers`, whose single permitted value for the computer use toolset is `["direct"]`.